**Otto Travel plugin: do I have to mention my loyalty number on each booking?**

You shouldn't need to, going by the plugin's own description. Otto Travel is a business travel plugin for Claude, and its marketplace listing says that loyalty numbers are added automatically to every reservation. The wording is "every reservation", so the claim isn't limited to one type of booking. Two of the plugin's tools are named for loyalty programs: `read_loyalty_programs` and `write_loyalty_program`. They appear in the same tool list as the booking tools `book_flight`, `book_hotel` and `book_car`.